**Q: We already have connectors and a semantic layer. Isn't the WisdomAI plugin for Claude just another connector?**

Not as its Claude marketplace listing describes it. The WisdomAI listing separates three roles. Connectors provide access to data. Catalogs and semantic layers provide definitions. The WisdomAI harness, which is the listing's name for what the product supplies inside Claude, applies both of those at runtime. The listing states the split directly: "Connectors provide access. Catalogs and semantic layers provide definitions." WisdomAI places itself in the third role, combining the access that connectors give with the definitions that catalogs and semantic layers hold at the moment a question is being answered.